`externalEditorContext`, when set to `true` in Claude Code's `~/.claude.json`, puts Claude's previous response into the external editor buffer that `Ctrl+G` opens, formatted as `#` comment lines. The amount shown is limited: Claude Code keeps the last 50 lines of the response. The place where the earlier part was cut is marked with this line:

```text
# … (earlier output truncated)
```